**Q: Is `AgentToolContext` anything more than a holder for the working directory? And I can't find it on the `anthropic` client in Python.**

It does three jobs as the execution context for tool calls on a self-hosted Claude Managed Agents worker (beta). It defines the working directory. It defines the path policy, through `allowed_roots` and `read_only_roots`. It can also download the session's skills.

In the Python SDK you import it from `anthropic.lib.tools.agent_toolset`, which also provides `beta_agent_toolset_20260401`, the function that takes the context and returns the standard tools:

```python
from anthropic.lib.tools.agent_toolset import (
    AgentToolContext,
    beta_agent_toolset_20260401,
)
```

The path policy guards the file tools (`read`, `write`, `edit`, `glob`, `grep`) and does not constrain `bash`. If you run `EnvironmentWorker`, the end-to-end worker helper, it manages the context automatically.